Two needs come up when writing a Claude Code plugin: referring to paths in a portable way, and providing a manifest for the plugin. According to the README of plugin-dev's plugin-structure skill, portable path references are made with `${CLAUDE_PLUGIN_ROOT}`, while the manifest is the file named `plugin.json`. The README sits in the GitHub repository anthropics/claude-plugins-official.